**What's the random-looking `echo` line that gets appended to every command in a Claude bash tool session for?**

That line is a sentinel, a marker showing where one command's output ends. Your application runs the Claude API bash tool's commands in a single bash process that stays alive, and a pipe to a live process never reports end-of-file, so reading until the stream closes doesn't work. Anthropic's Python example builds a fresh marker for each call and reads until it shows up:

```python
def execute_command(self, command):
    sentinel = f"__CLAUDE_BASH_DONE_{uuid.uuid4().hex}__"
    self.process.stdin.write(f"{command}\necho {sentinel}\n")
    self.process.stdin.flush()

    output = []
    for line in self.process.stdout:
        if sentinel in line:
            break
        output.append(line)
    return "".join(output)
```

Here `self.process` is the bash subprocess. A command that never finishes means the sentinel never arrives, so add a timeout as well.